**How Claude divided a tech workforce plan across a workbook**

A tech workforce program needed a visual summary, a program narrative, a map from inputs to impact, a strategic analysis, a measurement plan, and a staffing and budget breakdown. Claude gave each need its own sheet in one Excel file: Executive Dashboard, Program Design Template, Logic Model, SWOT Analysis Matrix, Evaluation Framework and Resource Planning, in that order. These six interconnected sheets make up the workbook in Claude Academy's program toolkit example.